**Tasks that call for the full viewer**

Checking traces without rendering, linking several parallel flows from one page, and displaying a run directory with a different shape have one thing in common. In `/claude-api hillclimb`, none of them is a job for the lite builder, `build-report-lite.mjs`. They correspond to the `--check` flag, the `--index` flag and the adapter route, and all three belong to the full viewer, `build-report.mjs`, which is used when it is on disk under the claude-api skill's base directory.